**Identifying a tool unambiguously on an MCP server**

When a client wants a particular tool executed, the server needs a key that points to exactly one of its tools. The Model Context Protocol (MCP, version 2026-07-28) gives that role to the tool's `name`, which is unique inside that server's namespace. Server authors should pick identifiers with a clear pattern: the bare word `calculate` is the kind to avoid, while `calculator_arithmetic` shows the recommended style. Clients learn these identifiers from the server's `tools/list` response.